An importing tool may report familiar vulnerabilities as if they were brand new after a project's move out of the earlier version of Claude Security, the Enterprise-plan beta. The reason is that moved projects and their findings received new IDs and carry the date of the move. The value `paused` is the status for a paused project. Both behaviors show up in the Claude Security API.